A policy researcher already follows artificial intelligence rules in Washington and Brussels. Now she wants to see what governments elsewhere are doing, plus treaty news and bills at Westminster.

The international part of the reg-feed-watcher source catalog, in Anthropic's claude-for-legal regulatory-legal plugin, has three entries for her, none needing authentication (URLs verified as of May 2026). It names the OECD AI Policy Observatory at `https://oecd.ai/en/` as best for tracking non-EU, non-US AI rulemaking. That site is HTML plus a newsletter and covers national AI policies and OECD guidance.

The Council of Europe (CoE) news page at `https://www.coe.int/en/web/portal/news` comes as RSS and HTML and covers CoE treaties, including the AI Framework Convention.

For UK bills, the catalog lists the UK Parliament Bills RSS feed at `https://bills.parliament.uk/rss/publicbills.rss`. That address is marked "verify", so she should check it first.